**Q: What does the single-cell-rna-qc pipeline actually do to my data, step by step?**

The `qc_analysis.py` script in the single-cell-rna-qc skill of Anthropic's Bio-Research plugin runs four steps on single-cell RNA-seq data:

1. It calculates quality control metrics: count depth, gene detection, and mitochondrial, ribosomal and hemoglobin content.
2. It applies permissive outlier filtering with MAD (median absolute deviation) thresholds on counts, genes and mitochondrial percentage (MT%).
3. It removes genes detected in few cells.
4. It generates before/after plots with threshold overlays.

The default thresholds are permissive on purpose: they retain most cells to avoid losing rare populations.